The TRES Finance tres-asc845-swap-reprice-skill sets swap inflow values from outflow values under ASC 845, and it skips transactions whose outflows give it nothing to work from. If the outflow's `fiatValue` field is null, the transaction is skipped and flagged. If the outflow total is $0, the transaction is skipped because there is nothing to propagate to the inflows. Both rules are part of the skill's error handling for Claude.